**Handling a conversation that is already gone**

Omar's chat app has a sidebar where people rename, label and delete past conversations. Sometimes a conversation had been removed in another window, and his code detected this by comparing the error's text with a phrase he had once seen.

The Claude Agent SDK for TypeScript gives a direct signal. Version 0.3.352 added `code: 'SESSION_NOT_FOUND'` to the errors that `renameSession()`, `tagSession()` and `deleteSession()` throw for a session that was not found. Omar's catch blocks hand the thrown error to one function:

```ts
function isMissingSession(err: { code?: string }) {
  return err.code === 'SESSION_NOT_FOUND';
}
```

When it returns true, the sidebar drops the stale row and shows a short notice. Any other error is reported as a failure. The check needs 0.3.352 or newer, the version that added the code.